The roadmap for a meeting-notes tool sold to city sports clubs has "wait for approval" written twice: once at launch and once beside each later round of edits. Clubs will connect their own organizations so that the tool's Claude usage is billed to them.

Both entries can go if the vendor is on invoiced billing, meaning that Anthropic invoices it for API usage and it buys no prepaid credits. For such an organization, Anthropic reviews neither the publication of a Linked billing app nor later changes to the live app. Publishing makes the app live at once. Afterward, a change saves on **Save changes**, or on uploading or removing a logo, with no review behind it.

Two things stay on the roadmap: the testing phase, with its test users and $50 USD cap ceiling, and client authentication setup before publishing. Linked billing is in beta under Claude Platform OAuth.